**Why API key requests may skip Inference hooks inspection**

A request made with an API key is not tied to any organization member. When Inference hooks are limited to members of selected custom roles, requests of that kind are not inspected at all. To find out whether this role-based limit is active, call the Compliance API endpoint GET `/v1/compliance/organizations/{organization_id}/settings` and open the `inference_hooks_configuration` setting. The boolean that reports the limit is `rbac_inclusion_enabled`: true means that only members of the chosen custom roles have their requests inspected.